**Q: On my Mac, generating a key for MCP Registry DNS login dies with `Algorithm Ed25519 not found`. I thought `openssl` was `openssl`. How do I get past this?**

The `openssl` binary that macOS ships by default is LibreSSL, which lacks Ed25519 in `genpkey`. Ed25519 keys for DNS authentication to the official MCP Registry (in preview) need OpenSSL 3.0 or later. Install OpenSSL 3 and invoke it explicitly, replacing `openssl` with the full path in each key command:

```bash
brew install openssl@3

# Apple Silicon
/opt/homebrew/opt/openssl@3/bin/openssl genpkey -algorithm Ed25519 -out key.pem

# Intel
/usr/local/opt/openssl@3/bin/openssl genpkey -algorithm Ed25519 -out key.pem
```

If you'd rather install nothing, use an ECDSA P-384 key. That codepath works on the default LibreSSL, and its TXT record uses `k=ecdsap384`.